**A failed file read that needs no action**

While Claude Code tidies her analysis scripts, a biology graduate student named Amara scrolls back through the transcript and finds a failed tool call. She worries that she has to repair something before the work can go on:

```text
Read file_path cannot contain null bytes (\0). Remove the null byte and try again.
```

Nothing is required of her. The path argument in that call contained a null byte, a character that file systems and search tools can't accept. Claude Code's Read, Write, Edit, NotebookEdit, Glob, and Grep tools check their path or pattern arguments for it, and the message names the tool and the argument, here Read and `file_path`. The call fails, the error goes back to Claude as the tool's result, and the turn continues. The message itself tells Claude to remove the null byte and retry.